Enterprise search results in Claude are retained with their associated chats. In the "Ask Your Org" project, available on Team and Enterprise plans, you can delete search data by deleting the conversation it belongs to. Enterprise organizations may have custom data retention policies that apply to all conversations, including those within the search project. Your organization Owner can provide the details.